**Q: I'm new to security. How many vulnerabilities can one good analyst realistically get through in a day, according to Kai?**

Damiano Bolzoni, co-founder and CTO of the cybersecurity company Kai, puts it at 10 to 20. In the Kai case study on claude.com he said, "A skilled security analyst can thoroughly investigate 10 to 20 vulnerabilities per day." He set that against the size of the queue: "Our customers were sitting on millions of findings." The case study explains where such a backlog comes from. Inside a large enterprise, security scanners never stop producing findings, and each one waits on a human security team to investigate it.